A double click in a bakery franchise's admin panel sent the same bulk job twice, so Claude is writing seasonal pastry descriptions in two identical runs. The developer wants to call off the second one and add a stop button for next time.

Jobs submitted to the Message Batches API, which processes Messages API requests asynchronously, can be stopped through the Anthropic Python SDK. The `cancel()` method takes the ID of the batch object that `client.messages.batches.create()` returned:

```python
cancelled = client.messages.batches.cancel(message_batch.id)
print(f"Status: {cancelled.processing_status}")  # "canceling"
```

The object returned by the call has `processing_status` set to `"canceling"`, and the stop button can display that value as confirmation. The code that reads batch results should also allow for `result.result.type` being `"canceled"`, which is one of the outcomes an individual request can have.